Tomasz leads sales at a software reseller and has three automated assistants qualifying leads, each set up a little differently. One performs better than the others. He wants to see how the setups differ, copy the strongest one and put the copy in front of visitors.

The ElevenLabs plugin for Claude covers each of these steps for agents built with ElevenAgents, the ElevenLabs product for AI voice and chat agents. Its Claude marketplace listing says: "Compare configurations, duplicate your best performers, and get shareable widget links to deploy."

For Tomasz, that means comparing the configurations of his three agents, duplicating the best-performing one, and then getting a shareable widget link to deploy it. All of this happens in the Claude chat, once he has signed in with ElevenLabs and connected his workspace.